Dana runs a small bookkeeping practice and wants Claude to dig through her inbox and calendar, but she hesitates because she wonders whether her messages will end up teaching future models. The Google Workspace connectors in Claude link Gmail, Google Drive, and Google Calendar to a conversation, and Anthropic does not train its models on the data that comes through them.

One exception matters for Dana, who is on Claude Pro. On consumer products, such as Claude Free, Pro, Max, Ultra, and Claude Code used with those accounts, a person can choose to allow chats and coding sessions to be used for model training. If she has made that choice, two kinds of content may be used to improve the models: text she copies and pastes from Gmail, Drive, or Calendar, and Claude's responses that include specific information from these connectors.